**`doc-machine` in html-plan**

`doc-machine` is the html-plan element that draws a lifecycle, with the screen for each state. Its text uses a header line such as `machine msg initial scheduled`, state lines of the form `state id [final]  # one short sentence`, and arrow lines of the form `from -event-> to : label`. An arrow shows its label, or the event name if it has none, so labels should be kept to a key, a code or two words.

```
machine msg initial scheduled
state scheduled   # Saved. Waiting for its time.
state sending     # The worker holds it.
state sent      final   # Moved to Sent.
scheduled -due->    sending   : at send_at
sending   -ok->     sent      : 250
```